Actions that a dynamic workflow already performed can happen a second time after a self-hosted Claude Managed Agents database restore. Each run that was still open at backup time gets resumed by the server, a concern for backups made on 0.20.0 or later. While the servers are stopped, review the runs and end those that should go no further. The command for both listing and ending them is `cma-server sched`.